`trackedMeetings` is a JavaScript Set of meeting IDs in the WebSocket example of the Zoom plugin's guide "Retrieve Meeting Details and Subscribe to Events". The example marks filtering against it as critical. The event handler reads the ID as `String(payload?.object?.id)` and returns without processing unless the set contains it. `trackMeeting` fetches a meeting's details and adds `String(meeting.id)`, and the ID is deleted when `meeting.ended` arrives.

```javascript
const trackedMeetings = new Set();

// in handleWebSocketEvent
const meetingId = String(payload?.object?.id);

// CRITICAL: Filter events - only process tracked meetings
if (!meetingId || !trackedMeetings.has(meetingId)) {
  return;
}

// in trackMeeting
const meeting = await getMeetingDetails(meetingId);
trackedMeetings.add(String(meeting.id));
```